Rewriting an expired Claude prompt cache costs 1.25× the normal input price (2× for a 1-hour cache), where a hit would have been charged the cheap read price. An agent runs into this when it waits synchronously for more than 5 minutes on a tool call or subagent request, and the parent's cache lapses before results return. Anthropic says to consider a 1-hour time-to-live (TTL) on the prefix in that situation. The clock in question, measured from the start of the request, is the 5-minute cache TTL.